**What does `directoryRead` do in the MCP Skills declaration, and what happens if I leave it out?**

In the Model Context Protocol (MCP) Skills extension, `directoryRead` is an optional setting that indicates whether the server supports `resources/directory/read`. It defaults to `false`, so leaving it out means that the server does not advertise directory reading.

An empty extension object is valid and indicates Skills support without directory reading. In `server/discover`, on protocol revision `2026-07-28` or later, that looks like this:

```json
{
  "capabilities": {
    "resources": {},
    "extensions": {
      "io.modelcontextprotocol/skills": {}
    }
  }
}
```

A server that does support `resources/directory/read` declares `"directoryRead": true` inside that object.